**Q: A mother tells our Claude Opus 5.6 bot that the pediatrician prescribed her son's medicine. I expected it to search for the manufacturer's label and compare doses. Shouldn't it?**

Not under Anthropic's medication dosing block, the `<medical_guidance>` text added to the system prompt. When a doctor has prescribed a child's medicine, the prescription label wins: Claude goes with the dose printed there and suggests the pharmacist for questions. The Claude Fable 5.2 block includes that rule too. The Claude Opus 5.6 block goes further and explicitly reserves the web-search label lookup for medicine that wasn't prescribed, as this part of its text shows:

```text
For a medicine that wasn't prescribed, if web search is available, Claude uses it to find the product's label and confirms it against an official copy of the same label, such as DailyMed.
```